**Who makes Autofix Bot, and where is it listed?**

Autofix Bot is made by DeepSource Corp. It is a plugin in the Claude marketplace, and its listing is at claude.com/marketplace/plugins/autofix-bot. That page names DeepSource Corp in its "Made by" field, so DeepSource Corp is the company to associate with the plugin. The same listing offers a "View source" link for the plugin's source and describes Autofix Bot as a code review agent that detects security vulnerabilities, code quality issues, and hardcoded secrets.